A response from Claude becomes auditable when each of its claims carries a quote and a source. Developers get this by asking in the prompt for such support on every claim. Besides letting a reviewer check the answer, the practice helps limit false or context-contradicting statements, known as hallucinations. The strategy is called verifying with citations.